**`TelemetryDestinationTestResponse`**

`TelemetryDestinationTestResponse` is the object that the Claude API returns from `POST /v1/organizations/telemetry_destinations/{destination_id}/test`. It describes the result of one test span sent to a telemetry destination and has two fields: `type`, which is `"telemetry_destination_test"`, and `result`, which tells how the test went. When the test succeeds, the body reads:

```json
{
  "result": {
    "type": "success"
  },
  "type": "telemetry_destination_test"
}
```